**Returning a result to Claude from an MCP tool**

What Claude reads after calling a tool on an MCP server is whatever the server placed in the `content` field of the returned object. For a text answer, that field is an array with a block of type `text`:

```js
return { content: [{ type: 'text', text: '...' }] };
```

In a JavaScript or TypeScript server built on the MCP TypeScript SDK, the code that produces this object is the tool's handler. It is supplied when the tool is registered with `registerTool`, and it executes each time Claude makes a call to that tool.